**The save and submit buttons of a Linked billing app, compared**

Several similar buttons appear when an Admin manages a Linked billing app in the Claude Console. Linked billing is part of the Claude Platform OAuth beta. The descriptions below assume that Anthropic reviews the app, which it doesn't for organizations with invoiced billing.

**Submit for review** appears twice during publishing: on the app's page, where it opens a dialog box, and at the end of that dialog box. Between the two clicks, up to three things can show up. **Prove your domain** supplies a DNS TXT record. **Include your connectors** concerns submitting connectors along with the app's review. A checkbox accepts terms, which may be the Linked Billing Beta Terms, labeled Linked Billing Terms there.

**Check** is clicked after the TXT record has been added where the domain's DNS is managed. The goal is a domain that reads **Proven**.

**Continue** moves on from a proven domain. **Next domain** is its counterpart when a live app's change names several domains, which are proven one at a time.

**Save changes** depends on status. For a live app with an edited name or homepage (**Appearance** tab) or edited redirect URIs (**Settings** tab), it only opens a dialog box. In **Testing**, **In review** or **Not approved**, it saves with no confirmation and no status change. That covers a live app whose previous change is in review, and an edit made mid-review replaces the version Anthropic is looking at.

**Save and send** ends the live-app dialog box. It does two jobs in one click: saving the change and sending it to review.